A market-analysis product caps spending on each report. When one report stalls at its cap, a user presses Cancel. The request succeeds, yet nothing changes, and the developer cannot find the cancel anywhere in the session's history.

Claude Managed Agents treats this case specially. A session created with a budget pauses when its consumed list cost reaches the cap, going idle with `stop_reason: budget_reached`. A `user.interrupt`, the event that normally halts the agent, is accepted and ignored during that pause. It is never persisted, so there is no record to locate. It changes nothing, and if an outcome (a rubric-graded iterate loop) is active, it is not marked as interrupted.

The product can recognize the pause from the `session.status_idle` event carrying `stop_reason: budget_reached`. It can then tell the user that the report is paused at its budget, rather than reporting a successful cancel.